**Q: `ANTHROPIC_BASE_URL` is exported in my shell, and `ant` used to respect it. Since I started adding `--profile work`, it seems to be ignored. Bug?**

That is the intended behavior in recent versions. The Anthropic CLI gives you two ways to override the API host that it sends requests to: the `ANTHROPIC_BASE_URL` environment variable and the `--base-url` flag. From `ant` 2.17.0, however, a request made with `--profile <name>` ignores `ANTHROPIC_BASE_URL`, which explains what you see. The exception is tied to the flag. When you name the profile through the `ANTHROPIC_PROFILE` environment variable instead, `ANTHROPIC_BASE_URL` still wins. Separately, `ant beta:worker` ignores `--profile` altogether.